JHorizon is a proprietary product from JAKALA, a data and AI company headquartered in Milan. It measures how visible client brands are inside generative AI engines. The result is a Findability Index, which clients use as a recurring KPI, according to Anthropic's case study on JAKALA. JHorizon and JHexagon are the two proprietary products that sit on JAKALA's Claude stack.